A real-estate research agent works through long listing pages. Sometimes it needs to move down a results panel a little at a time, and sometimes it already knows which "Contact agent" button it wants but the button is off screen.

The browser use tool on Claude Platform (`browser_toolset_20260801`) has one member for each need. `scroll` acts at a viewport position, given in `target` as a `CoordinateTarget` (a coordinate). Its `scroll_direction` is `"up"`, `"down"`, `"left"`, or `"right"`. The optional `scroll_amount` counts scroll-wheel notches, from 1 to 10, and is 3 when omitted.

`scroll_to` handles the known button. Its `target` is a `RefTarget`, a reference to an element, and it brings that element into view with no direction or amount.

The developer's executor runs both in its own browser. It should check the 1 to 10 range itself, since that bound is stated to Claude but not enforced by the API.